`"overloaded_error"` and `"rate_limit_error"` are two examples of the error types a PHP program can see when a Claude API request fails. They exist for programmatic classification, so a handler can compare against them and choose a branch. The Anthropic PHP SDK makes them available on the caught exception, through the `->type` property of `\Anthropic\Core\Exceptions\APIStatusException`.

```php
try {
    $client->messages->create(...);
} catch (\Anthropic\Core\Exceptions\APIStatusException $e) {
    if ($e->type?->value === 'rate_limit_error') {
        echo "rate limited\n";
    } elseif ($e->type?->value === 'overloaded_error') {
        echo "overloaded\n";
    }
}
```